`workspace_member_limit_exceeded` is an error code of the Claude API's Create Workspace Member endpoint (`POST /v1/organizations/workspaces/{workspace_id}/members`), which adds a user to a Workspace. It comes with HTTP status 400 and means that the workspace has reached the member limit that Anthropic set for it. The code is found in the response body as the value of `error.details.error_code`.